**Repeated failures from one IP address, and other bare statuses**

Too many failed requests from your IP address make the Claude Platform OAuth (beta) revocation endpoint answer `429`. A processing failure gives `500`, and an unfinished request gives `503`. All three are retried with backoff, and a recurring `500` goes to support. An overlong parameter (`400`) needs correcting rather than retrying, while an endpoint that Anthropic has turned off (`501`) means contacting support without a retry. These refusals carry only a status: expect a body that may not be JSON, or JSON whose `error` is an object instead of a string.